**Our tool waits for a person to click "Approve" before it returns. Can Claude's script just sit there until someone does?**

Only briefly. In programmatic tool calling on the Claude API (Claude calling your tools from code it runs in a code execution container, tool version `code_execution_20260120` or later), a pending call times out after about 4 minutes and raises a `TimeoutError` inside Claude's code. The clock starts when the code makes the call, which happens before the paused response reaches your client, so your approver has less than the full 4 minutes from when your server sees the request.

The paused response carries a `container` object with an `expires_at` timestamp. Don't put that time on the approval screen as a countdown: it falls after the call has already timed out, so it isn't your deadline.